**Claude sometimes asks for two tools in one turn. From a TypeScript tool runner loop, how do I reject that turn so nothing executes?**

Take over the turn. The runner (beta) yields the assistant message before the tools run, so inspect its calls and push both the assistant turn and your own results:

```typescript
runner.pushMessages(
  { role: "assistant", content: message.content },
  { role: "user", content: toolResults }
);
```

`toolResults` needs a `tool_result` for every call, so two in your case. That is the condition under which the functions are stopped. If you push only the assistant turn, the tools still run. Limit the number of turns when you deny calls this way. Alternatively, gate inside the tool's run function and return a "user declined" result, which works in every SDK.